Devices and drugs are summarized differently at the start of a protocol built on the NIH/FDA template. A device calls for its principle of operation along with every important component, ingredient and property, whereas a drug or biologic calls for dose and route of administration. Both kinds of detail go in the Description of Study Intervention field of the Synopsis, Section 1.1 of the template in the clinical-trial-protocol skill from Anthropic's `anthropics/healthcare` repository.